While preparing to share his Ruby chatbot with two friends, a hobbyist named Felix realizes that his secret key is pasted directly into the script and that he has never looked at what the connected server sends back or what its tools are allowed to do. The Ruby version of the Model Context Protocol (MCP) "Build an MCP client" tutorial lists three security practices for an MCP client: store API keys securely in `.env`, validate server responses, and be cautious with tool permissions.

For the first, Felix moves the key into a `.env` file:

```
ANTHROPIC_API_KEY=your-api-key-goes-here
```

The Ruby client loads that file with `dotenv` and reads the key with `ENV["ANTHROPIC_API_KEY"]`. The other two matter because the client executes every tool call Claude requests through the server and passes the results back to Claude.